`helm install` with the OCI chart `cma-sandboxes` deploys Claude Managed Agents sandboxes into a prepared Kubernetes namespace, and `--wait` holds the command until the dispatcher is ready:

```sh
helm install cma oci://us-docker.pkg.dev/anthropic-public-registry/sandboxes/charts/cma-sandboxes --version <version> --namespace cma -f cma-values.yaml --wait
kubectl -n cma get sandboxwarmpool cma-sandbox
```

The second command shows the warm pool of ready sandbox pods. Its READY column should reach 2, except on GKE, where it stays at 0.